# Worked example: reasoning from INT-0917 to a renewal play

Account A-2201 (Pelledryn Data Sciences) in the account-intelligence breakout of Anthropic's Agent SDK workshop (anthropics/agent-sdk-workshop) has a correct analysis that runs in five steps.

**Step 1: Look at interaction history.** The account record alone omits the decisive signal, so the agent goes to the interactions stored in `tickets.json`.

**Step 2: Find the sponsor departure note.** Interaction INT-0917, dated February 4, is an email from day-to-day owner Sarah Vance: "David Oyelaran announced yesterday that he's leaving Pelledryn Data at the end of the month. He's been our exec sponsor for the platform since we brought it in."

**Step 3: Cross-reference the churn-signals playbook.** `kb-churn-signals` names executive sponsor departure the #1 leading indicator of churn regardless of usage metrics. Its action is to identify and cultivate a new champion immediately, before the renewal conversation and without waiting for usage to decline.

**Step 4: Weigh the leading indicator against the lagging one.** Usage lags, while a sponsor's exit predicts churn before usage drops. Strong current usage offers no protection if David's successor evaluates tools with fresh eyes and no internal champion remains.

**Step 5: Recommend a specific recovery play.**

1. Handle the account as a champion transition and not as a standard renewal.
2. Seek an introduction to David's replacement as soon as that person is named, with the value story ready: usage data, feedback from the December quarterly business review, and the "essential" quote.
3. Build a deeper relationship with Sarah Vance, the best remaining advocate.
4. If possible, hold the renewal conversation earlier, while David can still give a warm handoff.